One real task is enough to get started. A new user picks a piece of actual work that week, delegates it, and looks at what is returned. Anthropic offers this as its starting advice for Claude Cowork, and its Claude Cowork product guide says the habits it teaches "compound from there," building on that first delegated task.